**A colleague mentioned "Alex" for governing Claude Enterprise access. Is that an Anthropic feature, and does it fix things by itself?**

Alex comes from Twine Security, which describes it as an AI digital employee. It uses the Claude Compliance API, the interface through which security platforms read Claude data, to bring identity governance to Claude Enterprise.

Alex maps who has access and which roles, groups, and connectors each of them holds. It also flags risks, for example accounts that were provisioned outside the identity provider. As for fixes, remediation is routed for human approval, so a person signs off on it. Twine Security has a setup guide for connecting the integration.